**What usually goes wrong with server-side fallback?**

*We're adding the `fallbacks` field to our Claude API calls. Which failures should we expect to debug?*

Server-side fallback, the beta that retries classifier-refused requests on another model, has three typical kinds of trouble.

First, a request doesn't fall back. Check that `fallbacks` is set, since the beta header alone changes nothing, and that the refusal's category isn't excluded.

Second, an unexpected model responds. Under `"default"`, the refusal's category picks the model, and Anthropic can change that routing.

Third, the `fallbacks` field causes an error. You get a 400 for more than three entries, for an entry key other than `model`, `max_tokens`, `thinking`, `output_config` or `speed`, and for `"default"` under the `server-side-fallback-2026-06-01` beta. The `server-side-fallback-2026-07-01` beta accepts `"default"`.